Federation rules, the Anthropic resources that tie a Google-signed identity token to an Anthropic service account, should be created once per environment. In Workload Identity Federation (WIF), a Google Cloud workload exchanges its identity token for a short-lived Claude API access token when a rule accepts that token. Giving production one rule and staging another means either rule can be revoked alone while the remaining environments keep working. The federation issuer does not need to be duplicated: `https://accounts.google.com` covers Cloud Run, Cloud Functions, App Engine, Compute Engine and GKE with Workload Identity, and rules are what tell workloads apart.